**Clicking the left mouse button through the beta Messages API**

To click the left mouse button, the beta Messages API's computer toolset offers one action with two ways of choosing the spot. Supplying `coordinate` places the click at that (x, y) pixel location, while leaving `coordinate` out clicks wherever the cursor already is. The Claude API reference names this action `left_click`. Its input object is `BetaComputerLeftClickInput`, and the tool-use block that wraps it is `BetaComputerLeftClickToolUseBlock`.

```
name: "left_click"
toolset_name: "computer"
input: BetaComputerLeftClickInput
```